`client.userProfiles().retrieve()` is the Java SDK method for `GET /v1/user_profiles/{id}` on the Claude API. Its counterparts are `client.UserProfiles.Retrieve()` in C#, `$client->userProfiles->retrieve()` in PHP, `client.user_profiles().retrieve()` in Rust, and `client.user_profiles.retrieve()` in Python and Ruby. A handler for user profile events (organization webhooks beta, not currently sent by Anthropic) uses it with the event's `data.id`, since the event carries IDs rather than the enforcement action or the profile. A `404` response means the profile was deleted.